**Q: I ran the function Claude asked for. How do I tell it the outcome? I assumed I'd add it to the assistant's message, since Claude made the request.**

The outcome belongs in a user message. The Claude API has a dedicated block for it, the tool result block, whose type is `"tool_result"`. It tells Claude what happened when you executed the tool, and it goes inside the content of a message with the `user` role:

```python
{
    "role": "user",
    "content": [{
        "type": "tool_result",
        "tool_use_id": tool_use.id,
        "content": "15:04:22",
        "is_error": False
    }]
}
```

Here `tool_use` is the tool use block from Claude's response. The assistant message containing that block stays in the history, and your user message with the result follows it.